**The four outcomes of one moderation rule**

Suppose the engine in the Claude Cookbook content moderation pipeline can't tell whether a rule applies, because its `scope` condition is undetermined. The rule then never fires: a false `when` (no violation) makes it `clear`, and anything else makes it `unknown`. A rule known not to apply ends as `out_of_scope`. A rule that applies ends as `fired`, `clear` or `unknown` for a true, false or undetermined `when`. The Python function `evaluate_rule(rule, fields, context=None)` implements these cases, starting with the scope check:

```python
if rr.scope_result is False:
    rr.outcome = "out_of_scope"
    return rr
```